A teacher will be out tomorrow and wants to leave a short math quiz for the substitute to photocopy. She once handed out a sheet with the right answer still in bold, and she has no time to proofread for stray hints.

The `k12-check-for-understanding` skill in Anthropic's k12-teacher-skills repository treats stems (question text) and choices as student-facing from the first draft. It tells Claude they must carry no annotation, symbol, label, bolding or formatting that identifies the key, references an error pattern or names a next step. The stated reason is practical: "Drafting them clean once makes the handout safe to hand over unedited." What each response reveals and the next step for it belong in the teacher-facing notes written for each item.